**Delta streaming for Managed Agents events and threads in Python**

Delta streaming for Claude Managed Agents came to the Anthropic Python SDK in two releases. For events, it shipped on 2026-06-30 beside webhook events for agents and deployments, scoping of vault credential injection, reverse pagination and agent overrides; that was version 0.115.0. For threads, it shipped on 2026-07-22 beside initial session events and model effort; that was version 0.118.0.